Lucas asked Claude to "pull the key details" from a batch of customer agreements. He received general contract information that did not line up with the columns his revenue policy uses.

The fix is to name the fields. The contract to ledger prompt for Claude Cowork lists the exact ASC 606 inputs, so the intake sheet comes back with the policy's columns and not generic contract metadata:

```
Extract the ASC 606 fields (performance obligations, standalone selling price, contract term, billing schedule, variable consideration) from every executed contract into the rev-rec intake sheet, and flag any that don't match a standard pattern for my review before booking.
```

Lucas runs it with Claude pointed at the folder that holds his contracts, revenue recognition (rev-rec) intake template and policy memo. Besides the five fields, the prompt asks for non-standard contracts to be flagged so that he reviews them before booking.